**Q: The knowledge-wiki notebook never passes an API key to the client. Where does it get credentials from, and in what order?**

The notebook in the knowledge-wiki quickstart (anthropics/claude-quickstarts) constructs `Anthropic()` with no credential arguments. The SDK therefore walks its standard credential chain and uses the first credential that it finds, in this order:

1. the `ANTHROPIC_API_KEY` environment variable
2. the `ANTHROPIC_AUTH_TOKEN` environment variable
3. the profile named by `ANTHROPIC_PROFILE`
4. Workload Identity Federation
5. the active `ant auth login` profile

Because the first match wins, a credential higher in the list takes precedence over anything below it. The quickstart's skill.md says to pick whichever method your organization uses, and `ant auth status` reports which credential source won.